When the only person who knows a workflow is leaving, a team faces a succession decision that could leave it unable to run a critical process on its own. A decision about vendor access can carry the same risk. Decisions of both kinds are the stated use for a skill in the Claude marketplace plugin by Lex from SigmaStudioz, What If the Steward Built This, and the skill is named `what-if-the-steward-built-this`.